While waiting to hear back from support, Lucía, an administrator at a telecom company, wants to know what she can still change in her organization's Claude Code setup now that it has stored as many settings versions as allowed.

Her organization has reached its settings history limit, the cap on stored versions of its settings documents, reported by the beta Claude Code Managed Settings API as `settings_history_limit_exceeded` (HTTP 400). In that state these actions are refused:

- creating or deleting an RBAC Group's settings
- creating or clearing the default settings
- reordering the groups

Changing the managed settings mode still works, through this endpoint:

```
POST /v1/organizations/claude_code/managed_settings/configuration
```

The exception is a mode change that would copy the organization settings into a new default, which does not work at the limit.